**Decision guide: matching an IT task to the Freshservice plugin for Claude**

The Freshservice plugin in the Claude marketplace on claude.com carries the tagline "Manage tickets, assets, changes, and IT requests." It lets users handle IT service requests, incidents and assets directly from Claude. Its listing describes an intelligent IT service management agent that helps a team resolve issues faster and keep operations running smoothly. The guide below pairs common tasks with the tool names that mention the same subject.

**If the task concerns a ticket:** the listing says that users can check ticket statuses in natural language. The ticket tools are `fetchTicket`, `fetchTickets`, `createTicket` and `updateTicket`.

**If it concerns an agent:** assigning agents is among the listed capabilities, and the agent tools are `fetchAgent` and `fetchAgents`.

**If it concerns an asset:** users can fetch asset details, according to the listing. One tool names assets, `fetchAssets`.

**If it concerns onboarding:** three tools apply, namely `createOnboardingRequest`, `fetchOnboardingRequests` and `fetchOnboardingRequestForm`.

**If it concerns offboarding:** the matching three are `createOffboardingRequest`, `fetchOffboardingRequests` and `fetchOffboardingRequestTickets`.

**If it is a routine IT workflow:** the listing states that such workflows can be automated using natural language.